To get a place for the code of an MCP (Model Context Protocol) chatbot client in Rust, the 2026-07-28 tutorial has Cargo generate a fresh project and then rewrites two files in it. The file `src/main.rs` receives the client's code, and `Cargo.toml` receives the manifest, including the line `edition = "2024"`. The project is named `mcp-client-rust`, and these two shell commands create it and enter its directory:

```bash
cargo new mcp-client-rust
cd mcp-client-rust
```